**One question, many files to read**

A Claude Managed Agents (beta) agent that answers questions singly sometimes meets one requiring a lot of reading. Splitting that reading among copies of the agent is fine. Unless the question covers hundreds of documents, turn dynamic workflows off and leave any instruction about starting a workflow run out of the `system` prompt. The configuration is a roster (subagent list) whose only entry is `{"type": "self"}`, passed to `client.beta.agents.create` in the Python SDK:

```python
multiagent={
    "type": "multiagent_20261001",
    "subagents": {"type": "enabled", "predefined_agents": [{"type": "self"}]},
    "workflows": {"type": "disabled"},
}
```